**The scheduled task detail page**

The detail page of a Claude Code cloud scheduled task opens when you click the task in the list at claude.ai/code/routines. It displays the task's repositories, connectors, prompt, schedule, API tokens, and GitHub triggers, along with a list of past runs. Cloud scheduled tasks, formerly called routines, are saved Claude Code configurations that run automatically; they are in research preview on Pro, Max, Ultra, Team, and Enterprise plans.